To dodge surprise charges, the developer of a gardening-advice chat on the Claude Messages API locked every conversation to one effort level. Quick questions about watering now get the same treatment as a full season's planting plan, and he would like to vary effort by turn without paying again for the whole history.

His caution has a basis: changing the top-level effort mid-conversation can invalidate all or part of the prompt cache, which reuses the conversation's repeated prefix. The option that keeps the cache is the per-message form of effort.

It comes with a condition. The per-message form keeps the cache only on the models and `thinking` settings that accept it, so he first has to confirm that his model and `thinking` configuration qualify. After adopting it, he should verify that `cache_read_input_tokens` stays nonzero in responses on turns where the effort changes.